**Which CloudTrail class covers a batch job on Claude Platform on AWS?**

Submitting a message batch, uploading a file, listing models and pulling a cost report have something in common on Claude Platform on AWS. AWS CloudTrail files the IAM actions behind all of them under its class for high-volume, data-plane operations. Sending messages, working with skills, editing user profiles and reading usage belong to that class too. Its name is Data events. CloudTrail has just one other class for these actions, Management events, which it reserves for control-plane operations.